Three different failures appear in the log of a theater company's access script. One request named a stage manager's email address, one named a team ID copied from an old spreadsheet, and one concerned a plugin that a lighting designer owns personally.

Each maps to a rule of the installation-settings endpoints in the Plugins API, which control who in a Claude Enterprise organization can use a plugin. The `{target}` in the path must be the literal `organization` or a group's `rbac_group_` ID; any other value, such as an email address, returns `400`. Setting a group that the organization cannot see in `GET /v1/organizations/rbac_groups` returns `404`, so IDs should come from that list, which needs the `read:rbac_groups` scope. Finally, these endpoints apply to organization-owned plugins only. The designer's member-owned plugin returns `404` because it has shares instead, which this API can read but not change.